**Q: Syntax for running the people report in Anthropic's HR plugin?**

The people-report skill in the human-resources plugin (from Anthropic's knowledge-work-plugins repository) is a slash command that takes the report type as its argument:

```
/people-report $ARGUMENTS
```

`$ARGUMENTS` stands for what you type after the command, and the skill's argument hint lists four choices: headcount, attrition, diversity, or org health. To get a turnover analysis, for example, you would type:

```
/people-report attrition
```

For a snapshot of the current organization, you would pass `headcount` in the same position.